Mei-Ling maintains a Model Context Protocol (MCP) server for a research lab's reports. She wrote reformatting instructions for one report, then duplicated them for a second and a third, changing only the document's name each time. The copies are piling up.

One MCP prompt with a parameter replaces all of them. An MCP prompt is a set of user and assistant messages that the server defines for clients, and the function that defines it on the server side can accept parameters. In Python, a document formatting prompt might expect a `doc_id`:

```python
def format_document(doc_id: str):
    # The doc_id gets interpolated into the prompt
```

The value of `doc_id` is inserted into the prompt's text. Mei-Ling writes the instructions once, and a client supplies the identifier of whichever report needs formatting when it requests the prompt through `get_prompt`.